Two environment variables can supply what a Go program needs to call Claude on Microsoft Foundry, one for the API key and one for the resource. In code, the Anthropic Go SDK's equivalents are the `APIKey` and `Resource` fields of `foundry.ClientConfig`. A program that authenticates with Microsoft Entra ID sets `AzureADTokenProvider` in place of `APIKey`. The client itself comes from `foundry.NewClient(cfg)` in `github.com/anthropics/anthropic-sdk-go/v2/foundry`.

```bash
export ANTHROPIC_FOUNDRY_API_KEY="your-api-key"
export ANTHROPIC_FOUNDRY_RESOURCE="your-resource"
```